Rafael's MCP client fails at login with `error=invalid_client`. His client ID is a web address, the JSON file there loads fine in a browser, and he has no idea what the server dislikes.

That file is a Client ID Metadata Document, and fetching it is only the first step. In the Model Context Protocol proposal SEP-991, created 2025-07-07, the authorization server then validates four things:

1. The `client_id` matches the URL.
2. The `redirect_uri` is in the allowed list.
3. The document structure is valid.
4. The domain is allowed by the server's trust policy.

A failure produces an error response with `error=invalid_client` or `invalid_request`. Rafael can check the first three himself, for instance whether he moved the file without updating its `client_id` field. The fourth depends on the server's policy. For binding rules he needs the current MCP specification, as SEP-991 is a historical record.